**Postmortem: a shipment audit agent that ran slowly and used too many tokens**

*What happened.* Our audit agent on the Claude API checks open shipments and reports the late ones. It called our `get_shipment` tool once per shipment, and each call returned a full tracking history. As the number of shipments grew, both run time and token use climbed, although the report stayed a short list.

*Cause.* The agent used standard tool use, in which each call is a separate round trip. Claude calls the tool, the result enters Claude's context, Claude reasons about it, and only then does the next call go out. Every trip costs latency and tokens. Even a small sequence shows the pattern: reading a profile, looking up orders and checking inventory is three trips, and most of the data gathered along the way is never needed again. Our tracking histories were that kind of data.

*Fix.* We moved the audit to programmatic tool calling (PTC). Claude now writes a script that treats `get_shipment` as a function, loops over the shipments and filters for late ones. The script runs in the code execution container. At each call the container pauses, the tool is executed, and the tracking history goes back to the running code. Our tool is client-side, and a PTC script can call server-side tools in the same way. None of the histories reach Claude's context, which receives only what the script finally outputs.

*Why PTC fit.* PTC suits tasks with many sequential tool calls and tasks with large intermediate results that should be filtered before they hit the context window. The audit met both conditions. Its token cost now scales with the list of late shipments, not with the histories that the script discards.